**OAuth over SSH: browser here, Inspector there**

Working on a remote host over SSH splits the OAuth flow across two computers. The browser in which you authorize is on one machine, and the loopback listener that must receive the redirect is on the other. The redirect gets to its destination only if the port is forwarded between them. The port in question is the OAuth callback port of the MCP Inspector TUI, which is `6276` unless the callback URL has been overridden.